A USD 22,000 customer in year four who pays in 12 days is not outranked by a USD 40,000 customer who needs 70 days to pay and was gone after one year. These hypothetical figures show why higher revenue alone does not make a better customer. The comparison appears in the guide for the lead-finder skill in Anthropic's Small Business plugin, where it explains ranking customers by value when building an Ideal Customer Profile.